**Keeping an MCP server's tools available in Claude Code**

Claude Code 2.1.121, released April 28, 2026, made two changes to the availability of MCP (Model Context Protocol) tools. A server that ran into a transient startup error was no longer left disconnected and got as many as 3 automatic retries. Separately, a server could be exempted from tool-search deferral, so that every one of its tools is always available. The exemption is set per server, by giving the `alwaysLoad` option in its config the value `true`.